**Porting a Claude Managed Agents setup from Java to Go, PHP and C#. Is the `auto` policy type named the same everywhere?**

Almost. The class for the `auto` permission policy, under which the server evaluates each tool call, is `BetaManagedAgentsAutoPolicy` in Java, PHP and C#. Go differs: it sets the `OfAuto` arm of the `PermissionPolicy` union to a type with a `Param` suffix.

Java 2.63.0+:
```java
.permissionPolicy(BetaManagedAgentsAutoPolicy.builder().build())
```

PHP 0.48.0+:
```php
permissionPolicy: BetaManagedAgentsAutoPolicy::with()
```

C# 12.48.0+:
```csharp
PermissionPolicy = new BetaManagedAgentsAutoPolicy()
```

Go 1.72.0+:
```go
OfAuto: &anthropic.BetaManagedAgentsAutoPolicyParam{}
```

If a project is on an older release than the one shown for its language, upgrade the SDK or build the request with cURL or `ant`.